Tunnel Certificates is a group of endpoints in the Claude API's beta organization reference, where it is documented under MCP tunnels. The group covers four operations: Create Tunnel Certificate, List Tunnel Certificates, Get Tunnel Certificate and Archive Tunnel Certificate. Each of the four carries the label "Deprecated", so the deprecation applies to the whole group and not only to some of its calls.